**Q: New to the Claude Tag API here. I keep seeing "Bundle Target" and can't tell what kind of thing it is. Is it a list of channels?**

It isn't a list. In the beta Claude Tag API, part of the Claude API, a Bundle Target stands for a single link: one Bundle attached to one Slack channel, or one Bundle attached to one Slack workspace. Those are the two target types today, and more types can be added, so avoid writing code that assumes channel and workspace are the only possibilities. You can read an individual Bundle Target with Get Bundle Target, `GET /v1/organizations/claude_tag/bundles/{bundle_id}/targets/{target_id}`.